A team working through Amazon Bedrock, Claude Platform on AWS, Claude Models on Google Cloud (Anthropic managed) or the Claude API directly can use Claude Managed Agents. Whichever of the four it picks, the status is beta, and choosing another model doesn't alter that because the product is in beta on all models. Expect some differences in features and session behavior on the platforms other than the Claude API.